**Getting your customer records ready for a ZDR check**

Pull two fields for every company you serve through your Claude-based product: its legal name and its primary domain. Any of those companies that you plan to mark as eligible also needs its own user profile. Should your design use workspaces to keep eligible traffic separate, confirm that you have Legacy ZDR too. These items are part of what Claude Platform requires before the end-customer eligibility check for zero data retention (ZDR).